A startup has a working prototype that fills out supplier order forms in a web browser through the Messages API. The founder now plans to move the workflow to Claude Managed Agents and assumes he can paste the same tool entry into the agent's tool list.

That entry, `browser_toolset_20260801`, is a client toolset: one declaration for a fixed group of Anthropic-defined member tools that the application executes. Client toolsets, which also include `computer_toolset_20260801`, are Messages API tools. They are not currently available as agent tools in Claude Managed Agents.

Claude Managed Agents offers its own options instead: a built-in agent toolset, MCP toolsets and custom tools. The founder can keep the form-filling workflow on the Messages API with the browser toolset, or redesign it around those three options if he moves to Managed Agents.